**Q: What format do the searchable tools take in the Claude Cookbook's "Tool search with embeddings"?**

They live in a Python list named `TOOL_LIBRARY`. Each entry is a tool definition dictionary with a `name`, a `description` and an `input_schema`. The schema has `"type": "object"`, a `properties` dictionary describing the inputs, and a `required` list. One entry looks like this:

```python
TOOL_LIBRARY = [
    {
        "name": "get_timezone",
        "description": "Get the current timezone and time for a location",
        "input_schema": {
            "type": "object",
            "properties": {
                "location": {
                    "type": "string",
                    "description": "City name or timezone identifier",
                }
            },
            "required": ["location"],
        },
    },
]
```

The recipe's four weather tools are `get_weather`, `get_forecast`, `get_timezone` and `get_air_quality`.